Months ago, Tom registered his company's design-asset MCP server in Claude Code by hand. Now he has added the same server as a connector from the Connectors Directory to try sending files to it, and nothing transfers.

When Claude Code has another entry for the same server, such as one from a plugin, an administrator, or your own setup, it uses that entry in place of the connector. Before testing file transfers (an experimental MCP extension), remove or disable every other entry.

At the Claude Code prompt, Tom runs `/mcp` to find or turn off an entry. It lists a replaced connector as hidden. Because he added this entry himself, he can remove it by name in his terminal:

```bash
claude mcp remove design-assets
```

Here `design-assets` is the name of his entry.